**Q: Where do MCP servers get declared in a Cowork plugin, and what kinds are there?**

They are declared in a JSON file named `.mcp.json`, placed at the plugin root, with each server listed by name under an `mcpServers` key. The create-cowork-plugin skill in Anthropic's knowledge-work-plugins repository describes three server types. A stdio server is a local process. An SSE server is a remote server that uses the server-sent events transport. An HTTP server is also remote, but uses the streamable HTTP transport. The skill's SSE example shows the overall shape of the file:

```json
{
  "mcpServers": {
    "asana": {
      "type": "sse",
      "url": "https://mcp.asana.com/sse"
    }
  }
}
```